**`POST /files` and `PATCH /files/{fileId}` in Google Drive API v3**

`POST /files` creates a metadata-only file. Its body is a File resource with fields such as these:

```
name, mimeType, parents[], description, properties{}, appProperties{}
```

`PATCH /files/{fileId}` updates metadata: the body holds the File resource fields to change, and the parameters are `addParents`, `removeParents` and `supportsAllDrives`. Including content at creation, or updating it later, requires the `/upload` host, as the google-drive-api skill's reference in anthropics/claude-tag-plugins notes.